**Long-running work that survives a restart in Claude Code**

Stopping, restarting or updating a background session's process no longer ends its long-running commands and workflows, and Windows is covered because its background shells get handed off rather than killed. If a daemon restart kills a worker, the worker picks up from its previous point automatically once the agents view is next opened. These background session and background agent improvements shipped in Claude Code 2.1.196.